**Test plan: a Claude API stream handler with and without eager input streaming**

*Scope.* The handler reads tool input from streamed Claude API responses. By default the API buffers each tool-input parameter and validates it before sending any `input_json_delta` event (a fragment of the input JSON) for it. Setting `eager_input_streaming: true` on a tool switches that buffering off.

**Case 1: event order.** Run one tool call with the flag and one without. Both should yield `content_block_start`, a run of `input_json_delta` events, and `content_block_stop`. No new event type appears. What differs is the timing and the validation guarantee.

**Case 2: small input, flag off.** Trigger a call whose input is `{"location": "Paris"}`. Buffering applies, but no delay should be visible.

**Case 3: large input, flag off.** Trigger a parameter of about 20K tokens. Expect several minutes with no fragments, because the unit of buffering is the whole parameter.

**Case 4: large input, flag on.** The first fragment should come immediately, and fragments should be longer.

**Case 5: strict tool.** On Claude Opus 5.6 and Claude Sonnet 5.6, set both `eager_input_streaming: true` and `strict: true`. The input is still checked and may land in one piece at the end, so the test must not assert gradual delivery.

**Case 6: malformed input.** Feed the handler invalid JSON. A client with no way to handle it should leave the flag off.

**Case 7: request builder.** The flag should be present on every user-defined tool when the request streams through `client.messages.stream(...)`, `stream=True`, or a tool runner with streaming on. It should be absent from non-streaming requests, which ignore it, and from server tools such as `web_search`, `code_execution` and `mcp_toolset`, where it is not a valid field.